A client service associate has been told to "get us set up" so that the firm's advisors can ask Claude about the accounts they custody at Schwab. She is not sure whom to call or whether she can finish the job herself.

Activation of the Schwab Advisor Services connector for Claude starts with Schwab. The firm contacts Schwab at 1-800-647-5465 and chooses option 4 to begin the activation process. The activation is for the firm, and a firm principal is required to approve it. The associate therefore cannot complete it on her own authority, and it makes sense for her to tell one of the principals that an approval will be needed. The connector is for advisors who custody with Schwab Advisor Services, and it gives Claude read-only access to Schwab Advisor Center information.